**Our security team blocks inbound traffic. Which way do the connections go for a Claude Enterprise MCP tunnel?**

They go outbound, from your network to Anthropic. An MCP tunnel in Claude Enterprise lets members use a private Model Context Protocol (MCP) server from claude.ai as a custom connector, and the tunnel stack (a few containers that you run from Anthropic's published images) needs outbound connections to work. The `tunnel-client` container opens those connections with a connect token and stays connected. When a member uses the connector, Claude's encrypted request arrives over that connection, passes to the `mcp-proxy` container, and reaches your MCP server. The response returns along the same path. Make sure the cluster or host that runs the stack is allowed to connect out to Anthropic.